**Q: Our finance lead needs to handle billing in Claude Enterprise. As far as I know, that means making her an Owner, which feels like too much. Any alternative?**

She doesn't need to be an Owner. On the Claude Enterprise plan, custom roles can grant admin permissions, which open specific administrative areas like billing, identity, or privacy to a member without giving them the Owner role. Create a custom role with the admin permission for billing, assign it to a group she belongs to, and set her role to "Custom," because custom roles have no effect on members with any other role.

For someone who does need the full set, there is the Owner access permission, through which a custom role grants all of an Owner's admin permissions.